A medical writer must draw a step-by-step diagram of a trial simulation for the report, and she wants each box to carry its equation and point to the code behind it.

The sim_finalize prompt of the Clinical Trial Forecast skill (anthropics/life-sciences) has Claude supply this as `flow.json`, the architecture as an ordered list of typically 8-14 stages:

```
{"stages": [...]}
```

Each stage has an `id`, a `label` of at most 4 words, a `sublabel` of at most 10 words, and a `category`, which is one of "input", "transform", "trial", "analysis" or "output". A `description` explains in 2-4 plain-language sentences what is drawn or computed and why. `math_detail` gives the exact equations or sampling rule in LaTeX-style text, plus 1-3 bullet notes on choices. `params_used` lists parameter ids, and `code_ref` names the functions in `simulate.py`.